**Which secrets are generated and which one you type in**

Three secrets for a self-hosted Claude Managed Agents Compose stack come from `openssl`, the database role is given as `cma_server`, and the Claude API key is filled in by hand. This block writes all five lines:

```bash
(umask 077; set -C; cat > .env) <<EOF
CMA_PG_USER=cma_server
CMA_PG_PASSWORD=$(openssl rand -hex 32)
ANTHROPIC_API_KEY=sk-ant-...
CMA_SERVER__API_KEY=$(openssl rand -hex 32)
CMA_STORE__CREDENTIALS_ENCRYPTION_KEY=$(openssl rand -base64 32)
EOF
```

Afterward, swap `sk-ant-...` for your key using an editor. The result is the `.env` file next to `docker-compose.yml`. Skip the block entirely when that file survives from a previous run.